**I was planning to flag individual Claude API calls as EFS and leave the rest of the workspace alone. Will that work?**

No. Enterprise Frontier Safeguards (EFS) is turned on for a workspace, and it applies to every request in a workspace that has it on. Requests that shouldn't run under EFS go through a separate workspace with EFS off.

Encryption with your own key has the same scope. A customer-managed key is optional, and when one is in place it encrypts that workspace's data. When you offer EFS to your customers, which is in beta, a workspace that you hold uses your key if you have one, and a customer's linked workspace uses the customer's key if they have one.